Does the host that issues Google access tokens have to be allowed when a Claude Tag Bundle holds a service account key? It doesn't. The hosts that do need listing are those of the Google APIs that Claude sends requests to, such as `storage.googleapis.com`. They go in `allowed_hosts`, a required list of strings on every Bundle credential, and this rule is the one for the `gcp_service_account_key` type, where Claude Tag gets the token from Google. The Claude Tag API is in beta, and access is restricted to Claude Enterprise organizations.